Asking for three documents when only two exist produced a duplicate in the recorded Level 3 run of the Claude Cookbook's July 2024 guide to retrieval augmented generation, a run made with Claude 3 Haiku for generation and Claude 3.5 Sonnet as the judge. The Claude re-ranker named index 0 twice:

```text
1, 0, 0
[1, 0, 0]
```

The first line is the reply and the second is the parsed list, with the repeat still present. The Python function that kept the duplicate is `rerank_results`.